**Worked example: three request styles in one Message Batch (Python)**

A developer wants Claude to answer a plain question, explain a topic in a teacher's voice, and continue an earlier conversation. The Message Batches API, which processes Messages requests asynchronously, accepts all of these in one submission. The Claude Cookbook example of October 8, 2024 combined these three kinds plus an image analysis request in a single call.

Every entry in the list has two keys. `custom_id` labels the request, and a descriptive string works well. `params` holds the Messages parameters: `model`, `max_tokens`, `messages` and, optionally, `system`.

```python
import anthropic

client = anthropic.Anthropic()
MODEL_NAME = "claude-sonnet-5-5"

def create_batch():
    batch_requests = [
        {"custom_id": "simple-question",
         "params": {"model": MODEL_NAME, "max_tokens": 1024,
                    "messages": [{"role": "user", "content": "What is quantum computing?"}]}},
        {"custom_id": "system-prompt",
         "params": {"model": MODEL_NAME, "max_tokens": 1024,
                    "system": "You are a helpful science teacher.",
                    "messages": [{"role": "user", "content": "Explain gravity to a 5-year-old."}]}},
        {"custom_id": "multi-turn",
         "params": {"model": MODEL_NAME, "max_tokens": 1024,
                    "messages": [
                        {"role": "user", "content": "What is DNA?"},
                        {"role": "assistant", "content": "DNA is like a blueprint for living things..."},
                        {"role": "user", "content": "How is DNA copied?"},
                    ]}},
    ]
    try:
        response = client.beta.messages.batches.create(requests=batch_requests)
        return response.id
    except Exception as e:
        print(f"Error creating batch: {e}")
        return None
```

In the second request, the system prompt sits in the `system` field beside `model`, `max_tokens` and `messages`. The third request carries its history inside `messages`: a user question, the assistant's earlier reply, then the follow-up question.

The Anthropic Python SDK call `client.beta.messages.batches.create` is in the beta namespace and is wrapped in `try`/`except`. A successful submission returns `response.id`. A failed one prints the error and returns `None`.